Nearly all traffic in a travel-itinerary builder is charged to partner agencies, so its team stops watching its own Claude spend and schedules a large internal content job at its own expense.

The team is half right. With Linked billing, a beta feature of Claude Platform OAuth, usage that you bill to a customer doesn't count toward your usage tier's monthly spend cap. The cap still governs those requests, however, because they run in your organization. Once your organization reaches it, the Claude API refuses all its requests with `enforced_spend_limit_reached`, including the ones that bill a customer.

The internal job is paid by the team, so it could push the organization to the cap and cut off every agency, whatever credit the agencies hold. Before starting it, the team should compare its own month's spend plus the job against the tier's cap.